**Q: I came across TikTok Ads Optimizer - Automations.app while looking for Claude plugins. What does it cover, and are its skills the kind that only look at things?**

Its skills are described as read-only, and the plugin includes 11 of these agent skills. TikTok Ads Optimizer - Automations.app is a plugin listed in the Claude marketplace on claude.com. According to its listing, it audits TikTok Ads campaigns, diagnoses Pixel and Events API, and plans Spark Ads and creative tests. It also reviews Smart+, budgets, targeting and catalog performance. Individual skills handle narrower jobs. For example, `tiktok-ads-account-audit` audits campaign performance, and `tiktok-ads-auction-budget` reviews spend pacing, bids, learning status and marginal cost before it proposes budget changes.